**Q: I'm new to MCP events. How can my client tell whether webhooks are reaching my endpoint? Do I need a separate health API?**

You may not need one. In the MCP Events extension (SEP-3415, 2026-10-05), a client refreshes a webhook subscription by calling `events/subscribe`, and the response to such a refresh MAY include a `deliveryStatus` object. It lets the client detect delivery problems without a separate monitoring channel. A subscription with failures reports something like this:

```json
"deliveryStatus": {
  "active": false,
  "lastDeliveryAt": "2026-02-19T15:45:00Z",
  "lastError": "http_4xx",
  "failedSince": "2026-02-19T15:50:00Z"
}
```

A healthy one shows `active: true` and `lastError: null`. The object is optional, and servers may omit it entirely, so write your client to work when it is missing.